**Credential formats in MCP's OAuth Client Credentials extension**

The OAuth Client Credentials extension for the Model Context Protocol (MCP) supports two credential formats. JWT Bearer Assertions, in which the client presents a token signed with its private key, are the recommended format. Client secrets, meaning a `client_id` together with a `client_secret`, serve simpler deployments. JWT assertions are preferred when possible, since they are short-lived and the signing key does not have to be transmitted.